**We ship one PHP library that customers point at different Claude providers. Can a single refusal-fallback setup cover all of them?**

It can't, because the mechanism in the PHP SDK depends on the provider. Plan for three paths:

- Where server-side fallbacks are supported, send the `fallbacks` parameter on `$client->beta->messages->create()` with the beta header `server-side-fallback-2026-07-01`.
- Where the provider has no server-side support, configure the client with `RefusalFallbackMiddleware`, and the SDK retries refused `->beta->messages` calls for you.
- On `MantleClient` (Amazon Bedrock) and `Foundry\Client` (Microsoft Foundry), write the retry yourself. Through at least SDK 1.22.0, these two clients have no `->beta`.

A refusal fallback sends a refused request on to another model, which for Claude Fable 5.2 is `claude-opus-4-8`. The middleware must name that model with the provider's own ID.